**Giving Claude local tools with no internet dependency**

Two needs point to running an MCP server on your own computer: tools for Claude that are local and don't rely on an internet connection, and a custom integration with an internal tool. Claude Desktop supports this by running a server on the device, packaged in the MCP Bundles format (MCPB). A server delivered this way is called a desktop extension.